Before publishing his birdwatching-log app as open source, a developer notices that his secret Claude API credential is pasted as a string near the top of the main file. Anyone who reads the repository would have it.

An API key written into source code can leak, and a leaked key leads to 401 errors (`authentication_error`). A 401 is not retryable, and a revoked or deleted key is one of its causes. The fix is to take the key out of the code and supply it through an environment variable, `ANTHROPIC_API_KEY`.

He should also check whether `ANTHROPIC_AUTH_TOKEN` is set in the same environment. When both are present, the API key wins over the token, so a stale key fails even when the token is valid. He should unset whichever one he does not mean to use.